Some events in a Claude Managed Agents session's history (beta) shouldn't influence which tool calls a reconnecting C# client treats as pending. The client leaves them out of that decision. It also keeps them off its list of handled event IDs, the list it later uses to skip events on the new stream. The events that get this treatment are those whose `ProcessedAt` property has no value. The rule covers the step where the client answers waiting calls from the history.